**Code review checklist for Zoom Meeting SDK Web Component View**

Component View places a Zoom meeting inside a container element of a web app. A reviewer can check an integration against the patterns in the Component View skill of the Zoom plugin, found in Anthropic's `knowledge-work-plugins` repository.

**Order of operations**
- The client comes from `ZoomMtgEmbedded.createClient()`, and that call runs once rather than on every render.
- The container element is fetched before initialization and handed to `client.init()` as `zoomAppRoot`.
- `client.init()` is awaited before `client.join()`, which receives `signature`, `sdkKey`, `meetingNumber`, `userName`, `password` and `userEmail`.
- A try/catch block surrounds the awaited calls so that errors are caught.

**Display settings in `client.init()`**
- `language` is a string. When it is absent, the UI language is `'en-US'`.
- `debug` is a boolean. Debug logging stays off unless it is set, since the default is `false`.

**The `customize` object**
- `meetingInfo` is an array that determines which meeting information is displayed. Values shown in the skill are `'topic'`, `'host'`, `'mn'`, `'pwd'`, `'telPwd'`, `'invite'`, `'participant'`, `'dc'` and `'enctype'`.
- Custom buttons live in the `toolbar.buttons` array, and each one has `text`, `className` and an `onClick` handler.
- The active speaker indicator takes its color from `strokeColor`. The parent key is written `activeSpaker` in the skill, so a reviewer comparing code with the skill will find that spelling there.

An initialization that passes these checks:

```javascript
await client.init({
  zoomAppRoot: meetingSDKElement,
  language: 'en-US',
  debug: true,
  customize: {
    meetingInfo: ['topic', 'mn', 'invite'],
    activeSpaker: { strokeColor: '#00FF00' }
  }
});
```